An IT administrator at a university research office has been asked to write a short note for staff about connecting Claude to the office's Snowflake account. Before drafting it, he wants an exact answer to one question: which tools does the connection list?

The Snowflake listing in the Claude marketplace has a Tools heading with two entries, Cortex Agents and Cortex Search. Those two names are the complete tool list on the listing, so his note can name both. The same listing describes the product behind them, the Snowflake MCP server, as a way to retrieve structured and unstructured data from a Snowflake account and to execute SQL queries in natural language. It mentions Cortex Agents a second time as well, saying that support for Cortex Agents empowers teams to unlock deep insights from their data.